**Pull request template: Anthropic Python SDK 0.x -> 1.x**

Use this template when a pull request raises the Anthropic Python SDK, the Python client library for the Claude API, from a 0.x release to 1.x. A major-version upgrade guide concerns the SDK package itself crossing a major version, so limit the pull request to that package change.

**Reference for every field:** `https://github.com/anthropics/anthropic-sdk-python/blob/main/MIGRATION.md`. It is the authoritative change list for this upgrade.

**1. Interpreter.** `MIGRATION.md` gives the new minimum Python version. Copy it here, next to the version that this service runs.

- Minimum stated in the guide: ______
- Version used by this service: ______

**2. Upgrade command.** The guide also supplies the command for performing the upgrade. Paste the one you ran and confirm that it matches.

- Command: ______

**3. Breaking changes.** Every breaking change is listed in the guide with before/after code. Add one line per entry and mark it "applied" with the files touched, or "not used here".

- Change: ______ Status: ______

**4. Syntax checks.** Where you were unsure how a call is written, name the program you consulted. Like every Anthropic SDK repository, `anthropic-sdk-python` has an `examples/` directory of runnable programs, and these are the reference for exact Python syntax.

- Example consulted: ______

**For the reviewer.** Open the guide beside the diff. Search the codebase for each "before" pattern and confirm that none remains.